A builder method and a schema keyword with nearly the same name appear together when Java code writes a raw JSON schema for Claude's structured outputs, the feature that shapes Claude's reply to a schema. The keyword `additionalProperties` is part of the schema. The method is how any keyword gets into the schema at all, `type`, `properties` and `required` included. In the Claude Java SDK that method is `putAdditionalProperty()` on `JsonOutputFormat.Schema.builder()`, and it takes the keyword's name plus a value passed through `JsonValue.from(...)`.

```java
.putAdditionalProperty("required", JsonValue.from(List.of("email", "plan_interest")))
.putAdditionalProperty("additionalProperties", JsonValue.from(false))
```